The head of a small accounting practice is unsure whether giving her team AI tools would change how quickly work gets done, and she would like to hear what other managers reported.

One data point comes from a Morning Consult survey that Zoom commissioned. In it, 84% of leaders whose teams use AI reported faster task completion and increased productivity. The figure reflects what those leaders said about their own teams. Anthropic's case study on Zoom explains that Zoom saw a need to streamline workflows so users could focus on tasks requiring human creativity and strategic thinking, and that it viewed generative AI as a potential solution. Zoom's AI assistant, AI Companion, powered by Anthropic's Claude and other third-party models, is what the company uses to automate routine tasks for that purpose.